# Worked example: continuing a paused response in the Claude API (beta)

Suppose an application calls `POST /v1/messages` in the beta Messages API with `resumption` enabled and receives a paused response. It makes three attempts to continue, and each returns a different HTTP 400 error.

**First attempt.** The application leaves out the token, and the reply is `resumption_token_required`. While `resumption` is enabled, nothing but a token can continue this response. The paused response did include one, so the application sends it as `resumption.token`. Had the paused response come without a token, the options would have been to start a new turn or to disable `resumption`.

**Second attempt.** The token is now present, but the application appended only some of the blocks returned before the pause. The reply is `resumption_request_changed`. This code has two causes: appended blocks that are not the complete blocks from before the pause, or a request that differs from the paused one in a field it must keep. For a changed field, the message names the first one that differs and the remedy is to send the same value. Here the remedy is to send the complete blocks.

**Third attempt.** Suppose the reply is `resumption_token_unusable`, meaning that the request could not continue from `resumption.token`. The application starts a new turn by removing both the token and the blocks it appended. If it were working on a Thread, it would create a new Thread.